**`Remote setup failed` and related messages in Claude Desktop**

`Remote setup failed` is one of four messages that Claude Desktop shows for the same stage of an SSH session. The others are `Setup didn’t finish`, `Couldn’t set up Claude Code on <host>` and `Claude Code won’t start on <host>`, where `<host>` stands for the remote machine's name. All four mean that the SSH login worked. The failure came afterward: Desktop couldn't copy Claude Code to `~/.claude/remote/` on the remote machine, or couldn't start it there. A code in square brackets in the message, such as `[CLI_UNRESPONSIVE]`, can point to specific steps.